The Claude apps gateway, Anthropic's self-hosted control plane for Claude Code, gives an organization four capabilities. The first is corporate SSO (single sign-on) login. The second is centrally enforced policy, the third is role-based access, and the fourth is per-user cost attribution. Anthropic listed these four when it introduced the gateway for Amazon Bedrock and Google Cloud on June 29, 2026.